A contractor building a training app for a language school is unsure what to set up when the program launches and what must wait until the class has started. He also wants to create several small-group rooms in one go.

The Zoom Windows Meeting SDK arranges its objects in levels, and the singleton hierarchy guide in the Zoom plugin (anthropics/knowledge-work-plugins) ties each level to a moment or purpose:

- Level 1 is used at app startup, before joining, for example `CreateMeetingService()` and `CreateAuthService()`.
- Level 2 is used after joining a meeting, for features, for example `meetingService->GetMeetingAudioController()`.
- Level 3 is for specialized sub-features, for example `boController->GetBOCreatorHelper()`.
- Level 4 is for batch or bulk operations, for example `boCreator->GetBatchCreateBOHelper()`.

So the contractor creates services at launch and fetches feature controllers once the meeting is joined. BO stands for breakout rooms, and creating many of them at once takes him down to Level 4.